Asking Claude several questions about one long report, in separate requests, does not require sending the report each time. The developer uploads it once and points each request at the stored copy. Microsoft Foundry (hosted on Anthropic) allows this, as do Claude Models on Google Cloud (Anthropic managed), Claude Platform on AWS, and the Claude API, which together are all the platforms with Files API support. The mechanism is a `file_id` reference in a Messages API request, placed in a `document` block for a file such as a PDF.